`WithOptions` on an `AnthropicClient` in the Claude C# SDK returns a copy of the client. It accepts a lambda that takes the options and returns a modified version through a `with` expression. Setting `ExtraHeaders` there makes the copy send those HTTP headers on every request, while the client that `WithOptions` was called on remains unchanged.

```csharp
var otherWorkspace = client.WithOptions(options => options with
{
    ExtraHeaders = new Dictionary<string, string> { ["anthropic-workspace-id"] = "wrkspc_other" },
});
```